Supporting longer and longer range work and making coding agents useful were two needs that Anthropic's API features met for the AI coding platform Cursor, beyond the models themselves. Co-founder Michael Truell matched a feature to each when he spoke with Anthropic. For making agents useful, he pointed to access to fast versions of Anthropic models. For long-range work, the feature he called incredibly important was prompt caching.